**Showing what was excluded and reviewing before sharing**

When failed samples are dropped during data cleaning, the lab should still be able to see which ones were excluded. The record of removed samples therefore travels forward as an input to the step that drafts the lab meeting slide. What that final step produces is treated as a draft, with the scientist as its first reader ahead of everyone else. Both practices appear in the drug-response slide example of Claude Academy's AI Fluency for Scientists (beta).